Returning from leave, an associate named Kwame picks up an engagement a colleague had been running. He wants to know who the other side is, what was decided last month, and where the earlier drafts went.

The answers are spread across a small set of files. In the matter-workspace layout of the privacy-legal plugin from Anthropic's claude-for-legal repository, each matter (one client or engagement) has a folder containing:

```
matter.md
history.md
notes.md
outputs/
```

`matter.md` records the client, counterparty, matter type, key facts and overrides, so Kwame finds the other side there. `history.md` is a dated log of events, decisions, drafts and reviews, which covers last month's decisions. `notes.md` holds free-form working notes. The `outputs/` subfolder stores skill outputs for that matter, but it is optional, so a given matter may not have one.